The roadmap template in `research-start`, a skill of the legal-clinic plugin in Anthropic's claude-for-legal repository, states the jurisdiction and practice area and then uses these headings:

```markdown
## Seed documents to read first
## Statutory starting points (UNVERIFIED)
## Case law areas to investigate
## Administrative / regulatory sources
## Secondary sources (for framework, not citation)
## Search terms
## Uncertainty flags
```

Seed documents are files the supervising attorney uploaded at setup. The statutory list carries VERIFY flags, the case law part names areas rather than cases, and administrative or regulatory sources appear only if applicable.